**Q: Why does the approval page list only the Claude organization my customer already linked? They have a second one and want the charges there.**

The approval page keeps offering only the currently linked organization until you unlink. In Claude Platform's Linked billing, a connection ties one of the customer's Claude organizations to the user profile you created for them. To bill through a different organization of theirs, you end that link and make a new one: unlink the customer, then link them again and have the approval given for the other organization.

Linked billing belongs to Claude Platform OAuth, a Beta Service. Its endpoints, parameters, and behavior can change during the beta, and it might not be suitable for production use.